# Code review: optional fields in Claude Compliance API activities (Python)

This Python function summarizes items from the `data` array returned by `GET /v1/compliance/activities`, the activity feed of the Claude Compliance API:

```python
def summarize(a):
    t = a.get("type")
    if t == "platform_memory_updated":
        return a["memory_id"], a["memory_store_id"], a["memory_version_id"]
    if t == "platform_memory_version_redacted":
        return a["memory_id"], a["memory_store_id"], a["memory_version_id"]
    if t == "platform_oauth_app_created":
        return (a["oauth_app_id"], a["operator_service_account_id"],
                a["redirect_uris"][0], a["workspace_id"])
```

**First branch: needs a fix.** `platform_memory_updated` is logged when an agent memory document's content or path changes. Only `memory_id` and `memory_store_id` are required IDs there. `memory_version_id` is optional, as is `workspace_id`, so use `a.get("memory_version_id")`.

**Second branch: correct.** On `platform_memory_version_redacted`, all three IDs are required: the memory (`"mem_01HX..."`), its store, and the version (`"memver_01HX..."`). Only if the function later reads `workspace_id` does it need `.get`.

**Third branch: three problems.**

- `operator_service_account_id` holds the tagged ID of the service account that the OAuth app's back end authenticates as when calling the Claude API. It is null or absent when none was set at creation, and for an app that uses Apple App Attest.
- `redirect_uris` lists where users may be sent back after authorizing the app. The field is optional, and the list is empty for an Apple App Attest app, so `[0]` can raise an error.
- `workspace_id` names the workspace that the app is scoped to, and it is null or absent for an app with no workspace scope.

A safer version of that branch:

```python
    if t == "platform_oauth_app_created":
        return (a["oauth_app_id"],
                a.get("operator_service_account_id"),
                a.get("redirect_uris") or [],
                a.get("workspace_id"))
```